**Am I right that item for Claude is pitched purely at following up with customers?**

No, that is too narrow. Follow-ups are one of four uses named in item's Claude marketplace listing. The listing says item can "turn scattered CRM data into usable context for research, planning, follow-ups, and customer-facing work." CRM here means customer relationship management, the records a team keeps on its customers. Research and planning appear in that sentence alongside follow-ups and customer-facing work, so someone studying an account or preparing next steps falls within the uses item describes for itself.